**Decision guide: which Claude model should you try first?**

Most workloads on Claude Platform begin with Claude Opus 5.6. The questions below identify when that default fits and when another model is the better first candidate.

**Do you need the highest capability available?** Begin with Claude Fable 5.2 (`claude-fable-5-2`), Anthropic's most capable model open to all customers. It is designed for demanding reasoning and long-horizon agentic work. Examples include agent sessions lasting hours, deep research with many steps, and analysis that ends in a finished document, spreadsheet, or deck.

**Is the job complex agentic coding or enterprise work?** Begin with Claude Opus 5.6 (`claude-opus-5-6`), which is built for long-running agentic coding and knowledge work. Autonomous coding agents that run for multiple hours belong here, along with large-scale refactoring, complex systems engineering, vision-heavy workflows, and computer use.

**Is the work well scoped, with a need for both speed and capability?** Begin with Claude Sonnet 5.6. It suits coding, agent, and enterprise workloads with clear boundaries: bug fixes, targeted code generation, data analysis, content creation, visual understanding, and agentic tool use.

**Are latency and price what matter most?** Begin with Claude Haiku 5.5, the choice for the lowest of both. It fits real-time applications, intelligent processing at high volume, subagent tasks, and cost-sensitive deployments needing strong reasoning.

Scope often separates two coding jobs. A single bug fix points to Claude Sonnet 5.6, while a refactor across a large codebase points to Claude Opus 5.6.